**When a browser vendor processed spoken audio**

Audio could reach a browser's vendor in versions earlier than 0.1.75: if Anthropic's speech-to-text service wasn't usable, the app switched to the speech recognition built into a browser like Chrome or Edge. Version 0.1.75 and later behave differently, declining to start at all in that case. Normally the audio streams to Anthropic's service just for the time a member speaks through the feature, which is dictation in the Claude Science desktop app.